# Decision guide: should a script rerun a failed MCP Inspector CLI command?

The MCP Inspector CLI's exit code, together with the `code` in the JSON error envelope it writes to stderr, shows whether a second attempt is sensible.

**Exit `4`: a retry can succeed.** The server couldn't be reached (DNS, connection refused, timeout or `fetch failed`), or the Server Card named by `--server-card` couldn't be fetched, which has the code `server_card_unavailable`.

**Exit `12`: change the URL first.** Here the destination guard refused an address, with the code `fetch_refused`. It refuses link-local and cloud-metadata addresses, schemes other than http(s), and redirects it won't follow. Unlike exit `4`, a retry repeats the refusal.

**Exit `11`: wait, then try again.** The server answered HTTP 429, and the code is `rate_limited`. The envelope includes `method`. When the server sent a `Retry-After` header that parses, it also includes `retryAfter`, the header as sent, and `retryAfterMs`. Check that the field exists before using it as a delay.

**Exit `5`: read the answer.** The server was reached and said no. `tool_not_found` means the named tool is missing, and `server_error` means a JSON-RPC error came back, as for an unknown prompt or a method the server lacks. `tool_is_error` means `tools/call` returned `isError: true`. The payload is still printed in that case, and the non-zero exit keeps an `&&` chain from moving on.

**Exit `130`: find out who stopped it.** A load test started with `--load` was interrupted by Ctrl+C or SIGTERM, and the code is `interrupted`. The CLI prints its summary before exiting, but that summary covers only what completed.